The design-space-explore skill in Anthropic's Claude for Manufacturing plugin tells Claude never to drop a failed or skipped row from the variant manifest, the per-variant record of a CAD run. A manifest that lists only what worked describes a design space narrower than the one actually explored. The `trade-study-report` skill, which scores variants from the manifest, would then score against that narrower picture without knowing it was incomplete.